A property manager is working through a contract that a contractor emailed over. Midway, Claude in Word pauses and asks him to approve an action. He is in a hurry and has a habit of approving such requests without reading them.

That habit defeats a safeguard. When Claude for Word proposes a risky operation, the user is asked to confirm before it runs. The check matters because of prompt injection, an attack that hides malicious instructions in text, comments, tracked changes, headers, or footers to trick Claude into unintended actions such as extracting data, modifying records, or doing something destructive.

He should read each confirmation carefully, see whether the proposed operation matches what he asked for, and withhold approval if it does not. Content from external sources, like this emailed contract, calls for particular care, and Claude for Word should only be used with trusted documents in the first place.